Occasionally a trivia-night app publishes a blank quiz. Its developer had written a fallback: if the streamed arguments for the quiz tool cannot be decoded, run the tool with empty defaults.

The tool uses fine-grained tool streaming on the Claude API (`eager_input_streaming: true`), which delivers input without server-side buffering or validation. The accumulated input might therefore be invalid or incomplete JSON. When it is, the tool cannot be run, and the app should report the failure back to Claude instead. The report is a `tool_result` block with `is_error` set to `true`, whose `content` is the raw input wrapped under an `INVALID_JSON` key and serialized to a string.

One case is excluded. A strict tool call's content block can stay open with its input cut short. That call gets no failure report and is left out of the next request.